**Q: I copied `web_fetch_20260209` from an old snippet. Is that still the newest, and did the older ones go away?**

It is not the newest, and all four versions of the Claude API's web fetch tool are available. The latest is `web_fetch_20260318`. It supports dynamic filtering, where Claude writes and runs code to filter fetched content before it reaches the context window, and it adds response inclusion control for agentic workflows.

- `web_fetch_20260309`: dynamic filtering and cache bypass
- `web_fetch_20260209`: dynamic filtering only
- `web_fetch_20250910`: basic fetch

Dynamic filtering is available with Claude 4.6 and later models and Claude Mythos Preview. Azure-hosted deployments on Microsoft Foundry support only `web_fetch_20250910`. To move to the latest version, change the `type` in your Python tool definition:

```python
tools=[{"type": "web_fetch_20260318", "name": "web_fetch"}]
```